Noor's platform team generates Claude Code skills from a template, one per internal service, and ships them all in a single plugin. Each skill registers several hooks. With the service count climbing into the hundreds, she wants to know how far this design can grow before she writes the next batch.

Claude Code 2.1.304 (October 19, 2026) set a cap on skill hooks. The skills that come from one place, meaning one repo, your own folder, or one plugin, can register at most 1,024 hooks and at most 16,384 matcher characters per session. The limits count across those skills together, not for each skill. Noor should therefore total the hooks across her plugin's skills and also total the characters in their matchers. At four hooks per skill, 256 skills reach 1,024, and long matchers could reach 16,384 characters sooner.